The tax-season-organizer skill belongs to Anthropic's small-business plugin, which lives in the GitHub repository anthropics/knowledge-work-plugins. Among its reference files is gotchas.md, headed "Good / Bad Patterns," which pairs a bad approach with a good one for common failure modes in tax estimates and 1099 preparation. The plugin's README cautions that it does not provide financial, tax, legal or HR advice, and that the owner and, where appropriate, a qualified professional should review all outputs before use.